**`platform_agent_session_updated` and `platform_agent_updated`**

`platform_agent_session_updated` and `platform_agent_updated` are two separate activity types in the Claude Compliance API feed at `GET /v1/compliance/activities`. The first records that an agent session was updated on the API platform, and it carries the session's identifier in `session_id`. The second records that an agent was updated on the API platform, and it carries the agent's identifier in `agent_id`. Each excerpt below shows a type with its identifying field.

```json
{"type": "platform_agent_session_updated", "session_id": "session_01HX..."}
```

```json
{"type": "platform_agent_updated", "agent_id": "agent_01HX..."}
```